# Design note: how gateway rates reach Claude Code clients

The `pricing` block of a Claude apps gateway holds a `multiplier` and `overrides`, rows of rates for one model on one upstream (inference destination). From Claude Code v2.1.268 on the gateway server, those rates also travel to developers' machines.

**Delivery.** The gateway places the rates in the `managed` policies it serves, under the managed setting `modelPricing`. A developer whom a policy matches then sees them in `/usage`, in the status line and in OpenTelemetry. Since managed settings are the carrier, a developer outside every policy receives nothing and keeps list-price figures. The client must be on Claude Code v2.1.242 or later to apply the setting, and on v2.1.271 or later to show a markup (a multiplier above 1).

**Contents.** For a policy whose `cli` block has no `modelPricing` of its own, the gateway adds the `multiplier` and one override row per model ID a client can request: the row belonging to the first upstream that serves that ID. Rates charged only by a failover upstream aren't sent; they remain on the gateway.

**Exception for upstreams with a `groups` list.** If such an upstream is first to serve a model ID, no row is added for the ID. Developers see Claude Code's own rate multiplied by the `multiplier`, and that own rate is the model's standard rate whenever Claude Code recognizes the ID.

**Policy control.** An empty value opts a policy out, leaving its developers at list price:

```yaml
cli:
  modelPricing: {}
```

A policy that instead defines `modelPricing` with its own `multiplier` or `overrides` keeps that value intact, with no gateway rates added.